**Q: In the Zoom Team Chat demo app, my browser is requesting `/api/channel/...` and getting 404s. Which paths is it supposed to use?**

Paths matching `/api/channel/*` are the old routes. The Team Chat runbook in the partner-built Zoom plugin (anthropics/knowledge-work-plugins) lists the current demo pages as `/team-chat/user-demo` and `/team-chat/bot-demo`, and it says that the API path `/team-chat/api/*` should resolve. It has you confirm this across both the app routes and the reverse proxy. If the browser is still calling the old `/api/channel/*` routes and receiving 404, the runbook gives two fixes: update the frontend so that it calls the current paths, or keep compatibility routes for the old ones.